**Answering a tool call now and again later**

Replying to Claude's tool call with `status: "running"` and sending another `tool_result` for the same call afterward works only under one condition: the tool is a custom tool, and the request defines it. For any other tool, the Messages API refuses both the running status and the follow-up result. These two kinds of result are called running results and late results. Having either of them, or the wait tool, makes the request one that uses async tools.